**Q: What is the Fastly Agent Toolkit, and who makes it?**

The Fastly Agent Toolkit is a plugin listed in the Claude plugin marketplace, and Fastly itself makes it. Its short description reads "Fastly development tools and platform skills". The plugin bundles six specialized skills whose purpose is to give a coding agent deep knowledge of the Fastly edge cloud platform. A skill here is a set of curated reference documentation on one area, which the agent consults when it works on Fastly projects. The six areas include the platform itself, the Fastly CLI, and individual developer tools such as Falco and Viceroy.